A client service associate can't remember where a prospective client's statements went. They could be attached to a contact record, saved on the firm's drive or buried in an email thread, and checking each place in turn is slow.

When the advisor chooses to search connected tools, the prospect-intake skill in Anthropic's Claude for Financial Advisors plugin has Claude check three kinds of system: the CRM (Redtail, Salesforce, Wealthbox), the firm's document store and email. The connected systems are searched in parallel, so that one coming back empty doesn't block reading the others. The one exception is when two CRMs are connected: Claude searches one and asks which is the book of record before touching the other. If no CRM, document store or email is connected, Claude is told to say so plainly and fall back to asking for an upload.